`group_type` is an optional string argument of the `anthropic_rate_limits` data source in the public beta Anthropic Terraform provider. It filters the returned rate-limit entries by the type of group they belong to. Six values are available: "batch", "files", "model_group", "skills", "token_count" and "web_search". The following block asks only for entries whose group type is "files".

```hcl
data "anthropic_rate_limits" "files" {
  group_type = "files"
}
```